Someone working in a Claude Console account who needs Anthropic's Support team, for instance about a Claude API connection error that firewall, network and VPN checks did not resolve, can start from the Console itself. The path begins at the user's initials in the lower left corner and ends at the item labeled "Get help." The message icon at the bottom right of the Claude Help Center is an alternative.